**Briefing: the database skills in the PlanetScale plugin**

*What they are.* The PlanetScale plugin in the Claude marketplace is more than its MCP (Model Context Protocol) server. It also bundles expert database skills for Claude.

*Which technologies they cover.* There are four:

- MySQL
- PostgreSQL
- Vitess
- Neki, PlanetScale's sharded Postgres offering

*What the listing claims.* The plugin's marketplace listing says the skills give Claude deep knowledge in eight areas: schema design, indexing strategies, query optimization, transaction handling, sharding patterns, VSchema setup, online DDL (data definition language) operations and production-safe migration workflows.

*How a user calls on them.* Requests for design and migration advice are written as ordinary questions. The listing offers two examples, each matching a claimed area of knowledge:

| Example prompt | Related area |
|---|---|
| "Help me design an index strategy for this query pattern" | Indexing strategies |
| "What's the best way to run this schema migration safely on PlanetScale?" | Production-safe migration workflows |

*How they relate to the server.* The skills supply database expertise. The plugin's authenticated, hosted MCP server supplies the connection, giving Claude direct access to the user's PlanetScale organizations, databases, branches, schema and Insights data. A user who installs the plugin gets both.